Choosing which Anthropic organization to sign in to matters during an Enterprise Frontier Safeguards (EFS) platform application on Amazon Bedrock, because an applicant has no way to unlink its AWS account on its own afterward. The right choice is the organization meant to hold the user profiles that identify end customers to Anthropic. After signing in, the applicant connects the AWS account, submits its request to be a platform, and agrees to the EFS terms for customer use. All of this takes place in the Verification Portal.